**When a sign-in page needs to check Okta Verify from Claude Desktop's browser**

Some sign-in pages check for a desktop agent, Okta Verify being one example, and some websites communicate with devices on the local network. For pages like these opened in Claude Desktop's built-in browser, version v4.4212.0, dated 2026-10-29, introduced a question on the site's first attempt and a control that is set site by site. That control sits in the browser's menu under the name "Local network access".